**I gave cloudflared its token and assumed it would find the proxy by itself. Every call through my Claude Platform MCP tunnel returns a 500, though. What's missing?**

A local target is the likely gap. cloudflared, the service in the tunnel stack that connects out to the tunnel edge, has to be told where to send traffic. Lacking a target, it logs `No ingress rules were defined` and callers see HTTP 500, so check its logs for that line.

Add two settings to the cloudflared service: the flag `--url http://localhost:8080` and `network_mode: "service:mcp-proxy"`. MCP tunnels are in research preview on Claude Platform.